No save question should reach the advisor when nothing is going to be written. If the analytics can run on a portfolio that is already saved, if the analytics platform isn't connected, if there are no household holdings to build from, or if the platform's security search failed, Claude is told to skip the permission request altogether. Anthropic's Claude for Financial Advisors plugin writes this limit into Step 2b, the Portfolio Analytics step, of its portfolio-rebalance-review skill.